The pitch-deck skill's formatting standards, part of the Pitch Agent plugin in Anthropic's anthropics/financial-services GitHub repository, call for identical font sizes in all text boxes at the same hierarchy level. "Segments Included" content matches "Segments Excluded" content, and "Definition" content matches "Scope Rationale" content. Left column bullets match right column bullets. All label boxes match each other, as do all section headers. One exception applies: sub-bullets or secondary text may use a smaller font than primary bullets, provided this is consistent across all boxes.